At a logistics company on Claude's Enterprise plan, Hana wants one URL that the dispatch team can use to get into the organization, but nothing is active yet. The company doesn't use SSO (single sign-on), so the invite link feature is available to it, though on non-SSO Enterprise plans it is disabled by default.

As an Admin, Hana enables it in three moves. She opens Organization settings > Members, clicks "Add member," and turns on Invite link in the "By invite link" tab. A colleague with the Owner or Primary Owner role has a second route as well: those roles can also enable invite links in Organization settings > Organization and access. Had the company been an SSO organization, neither route would help, because invite links are not available there.